**An operator hit our stop button while a Managed Agents session was already out of budget. We've since removed the cap. Why has no `workflow_run.status_running` event arrived for that run?**

If your stop button sends `user.interrupt`, the interrupt may have paused the run, and a budget update doesn't undo that. In Claude Managed Agents (beta), changing or removing the budget resumes only what the budget paused. A workflow run paused by an interrupt stays paused and gets no `workflow_run.status_running` event from the update, even when the interrupt was sent while the session was at its budget.

Continuing it takes two steps in order: change or remove the budget, then send a `user.message` asking the agent to continue its runs. You've done the first. Order matters because a session at its budget rejects `user.message` with a 400 error.